Claude for Research Labs connects Claude to the databases and files that a user's research depends on. Anthropic says it holds context across a long conversation, helps the user spot gaps in the evidence, and drafts sections grounded in that material. It is one of the products and programs Anthropic lists to support higher education.